**Q: We want Claude Code in our GitLab pipeline running through Google Cloud. What do we need before writing any YAML?**

Three things must be in place before a Claude Code job in GitLab CI/CD can run on Google Cloud's Agent Platform with Workload Identity Federation (WIF), the mechanism that lets a CI job impersonate a Google service account without a key file:

1. Google Cloud's Agent Platform API is enabled in your GCP project.
2. Workload Identity Federation is configured to trust GitLab OIDC, so the identity token that GitLab issues to the job is accepted.
3. A service account exists with Google Cloud's Agent Platform permissions.

Claude Code for GitLab CI/CD is in beta and is maintained by GitLab, so its features may change.